**Which connector listings need Verified before publishing**

Anthropic approves submissions to Claude's Connectors Directory as Community connectors by default, and the author then selects **Publish** in the developer portal at claude.ai/directory/manage. That approval isn't enough for a remote MCP server whose users don't all connect to the same address, such as a server with per-customer URLs. Such a listing has to hold the **Verified** label before it can be published. The rule covers any submission that selected **Users connect to different URLs** in the Connection step, whether the choice was **Multiple URLs** or **URL pattern**.